# Annotated Script: Reviewing `feature-branch` with Two cURL Calls

This shell script points a Claude Managed Agents reviewer running `claude-opus-5-6` at one branch of a GitHub repository. It uses the `managed-agents-2026-04-01` beta and assumes an existing environment, `env_abc123`.

```bash
HEADERS=(
  -H "Content-Type: application/json"
  -H "x-api-key: $ANTHROPIC_API_KEY"
  -H "anthropic-version: 2026-10-21"
  -H "anthropic-beta: managed-agents-2026-04-01"
)

curl -X POST https://api.anthropic.com/v1/agents \
  "${HEADERS[@]}" \
  -d '{
    "name": "Code Reviewer",
    "model": "claude-opus-5-6",
    "system": "You are a senior code reviewer. Be thorough and constructive.",
    "tools": [
      {
        "type": "custom",
        "name": "run_linter",
        "description": "Run the project linter on a file",
        "input_schema": {
          "type": "object",
          "properties": {
            "file_path": { "type": "string", "description": "Path to lint" }
          },
          "required": ["file_path"]
        },
        "permission_policy": { "type": "auto" }
      }
    ]
  }'

curl -X POST https://api.anthropic.com/v1/sessions \
  "${HEADERS[@]}" \
  -d '{
    "agent": { "type": "agent", "id": "agent_abc123", "version": 1 },
    "environment_id": "env_abc123",
    "async_tools": { "type": "enabled" },
    "title": "Code review session",
    "resources": [
      {
        "type": "github_repository",
        "url": "https://github.com/owner/repo",
        "mount_path": "/workspace/repo",
        "authorization_token": "ghp_...",
        "checkout": { "type": "branch", "name": "feature-branch" }
      }
    ]
  }'
```

**Order.** The agent call comes first because a session needs an agent that already exists. Its response returns the `id` (`agent_abc123` here) that the session call names, together with the environment, async tools setting, title and resources.

**System prompt.** The reviewer's instructions are one string under `system`, at the top level of the agent body beside `name`, `model` and `tools`.

**Custom tool.** Five keys describe `run_linter`: `type`, `name`, `description`, `input_schema` and `permission_policy`. The JSON Schema requires a single string, `file_path`. With the `auto` policy a call can pause for approval, so an unattended run should answer `deny`, and paused calls should never all be answered `allow`. The built-in `agent_toolset_20260401` toolset can be listed in the same array.

**Repository.** Besides `url`, three fields control the mount. The location is `mount_path`, the GitHub token travels in `authorization_token`, and `checkout` picks the branch by pairing `"type": "branch"` with the branch `name`.